# Questions and answers: beta agents and beta message batches in the Anthropic TypeScript SDK

**Where do agent methods live?**
They are in the beta namespace, at `client.beta.agents`. `create({ ...params })` maps to POST /v1/agents, `retrieve(agentID, { ...params })` to GET /v1/agents/{agent_id}, and `update(agentID, { ...params })` to POST /v1/agents/{agent_id}. A `BetaManagedAgentsAgent` comes back from all three.

**How do I see several agents at once?**
Call `client.beta.agents.list({ ...params })`. The request is GET /v1/agents, and the result is typed `BetaManagedAgentsAgentsPageCursor`.

**Can I delete an agent the way I delete a message batch?**
No `delete` method is listed for `client.beta.agents`. The method to use is `client.beta.agents.archive(agentID, { ...params })`, which posts to /v1/agents/{agent_id}/archive and returns the `BetaManagedAgentsAgent`. Environments and sessions differ here, since `client.beta.environments` and `client.beta.sessions` each provide `archive` and `delete`.

**What does deleting a beta batch look like?**
`client.beta.messages.batches.delete(messageBatchID, { ...params })` sends DELETE /v1/messages/batches/{message_batch_id} and returns `BetaDeletedMessageBatch`.

**Which call fetches a beta batch's results?**
That is `client.beta.messages.batches.results(messageBatchID, { ...params })`, a GET on /v1/messages/batches/{message_batch_id}/results whose return type is `BetaMessageBatchIndividualResponse`.

**Do the batch and agent lists share a naming pattern?**
Their suffixes differ. `client.beta.messages.batches.list({ ...params })` sends GET /v1/messages/batches and returns `BetaMessageBatchesPage`, while the agent list type ends in `PageCursor`.